A security engineer at a materials company, Adaeze, is reading old process logs from a mixed fleet of Macs, Windows PCs and Linux workstations. The scientists all ran analyses in the same app, yet their activity looks different on each platform.

That difference is expected with the Claude Science desktop app, whose access ended on December 16, 2026 (January 8, 2027 for Enterprise). The app runs analysis code inside a local sandbox on the member's own computer, and how that sandbox appears to endpoint detection and response (EDR) tools depends on the operating system. On macOS, the processes are ordinary child processes that host-level EDR can see. On Windows, they run under the member's account inside a Windows AppContainer. On Linux, they sit in a separate PID namespace, so EDR won't see them as ordinary children of the app. Claude Science is now in Claude.